Does a cURL script need a new URL or an extra header to use tools or prompt caching with Claude? In Anthropic's raw HTTP examples it needs neither. The body gains `tools` for tool use or `cache_control` for caching, and the rest of the command is unchanged:

```bash
curl https://api.anthropic.com/v1/messages \
  -H "Content-Type: application/json" \
  -H "x-api-key: $ANTHROPIC_API_KEY" \
  -H "anthropic-version: 2026-10-21" \
  -d '{"model":"claude-opus-5-6","max_tokens":16000,"system":[{"type":"text","text":"<large shared prompt...>","cache_control":{"type":"ephemeral"}}],"messages":[{"role":"user","content":"Hello"}]}'
```

Just those three headers accompany the call, and its target is the regular Messages endpoint.